Personal keys and legacy workspace keys are the two types of API key that come with a qualifying role in a Claude Platform workspace. A member can create either type in their workspace if they are a Workspace Limited Developer, a Workspace Developer, or a Workspace Admin. The rule has one exception, the Claude Code workspace, where Claude Code mints a per-user key at sign-in and keys can't be created manually from the Claude Console.